**Returning several selected labels for one question (Claude Agent SDK)**

When a user picks both "Introduction" and "Conclusion" for one of Claude's clarifying questions, the application has two labels to send under a single key. The Claude Agent SDK accepts them joined by a comma and a space (`", "`), as in this TypeScript fragment:

```typescript
answers: {
  "Which sections should I include?": "Introduction, Conclusion"
}
```

Passing the array `["Introduction", "Conclusion"]` works as well. Either form is valid as the value in the `answers` object for a multi-select `AskUserQuestion` question.